# Questions and answers on the MCP Antitrust Policy

**Who can join technical work on the Model Context Protocol (MCP)?**
Anyone can. The MCP Antitrust Policy makes technical participation open to all, subject only to compliance with the project's charter and other governance documents.

**Does participating in MCP restrict what my company can sell?**
No. Participants remain free to make, sell, or use any product and to compete in the marketplace in other ways. Nothing in the policy prohibits or limits that ability, and the antitrust laws behind the policy have vigorous competition as their goal.

**Does the policy add legal duties beyond antitrust law?**
That is not its intent. The policy takes a conservative approach in order to promote compliance, and it is not meant to create duties or obligations that go further than the antitrust laws actually require.

**Which prevails if the policy and an antitrust law disagree?**
The law prevails. In any inconsistency between the two, the antitrust laws preempt and control.

**Can I rely on the policy to answer a specific legal question?**
The policy provides general guidance on antitrust compliance. Specific questions should go to each participant's own legal counsel.

**How do I reach the MCP project about a matter the policy covers?**
Email antitrust@modelcontextprotocol.io and reference "Antitrust Policy" in the subject line, as in this example:

```
To: antitrust@modelcontextprotocol.io
Subject: Antitrust Policy
```